**Does a schema guarantee a matching response every time?**

Not in every case. A developer who sends a JSON schema through structured outputs on the Claude API usually gets conforming output, but a rare response can still miss the schema. To learn when that has happened, read the field that explains why generation ended, `stop_reason`. With a model released in a generation later than Claude 5.5, that field can come back as `schema_enforcement_failed`, which flags the mismatch.